Code ported from an always-on worker to a webhook handler gains one duty when its Claude Managed Agents (beta) sessions use memory stores. The always-on worker polled through `run()` (Go: `Run()`) and had each item's secret without help. The handler claims work on its own, so the method that processes the item needs the secret handed over in order to mount the stores. In the Python call to `handle_item()`, the line is:

```python
# The per-session secret is what lets the worker mount the session's memory stores.
work_secret=work.secret,
```

TypeScript spells the argument `workSecret`, and Go spells it `WorkSecret`.